The cash flow statement structure in the 3-statement-model skill's formula reference (anthropics/financial-services) gives cash from investing (CFI) a single line, negative capital expenditure linked to the D&A schedule. Cash from financing (CFF) has four lines: debt issuance and repayment from the debt schedule, equity issuance tied to Common Stock/APIC (additional paid-in capital) on the balance sheet (BS), and dividends from the retained earnings (RE) schedule.

```
CASH FROM INVESTING (CFI)
  - CapEx (LINK: DA schedule)
  = CFI

CASH FROM FINANCING (CFF)
  + Debt Issuance (LINK: Debt)
  - Debt Repayment (LINK: Debt)
  + Equity Issuance (LINK: BS Common Stock/APIC)
  - Dividends (LINK: RE schedule)
  = CFF
```